**An encrypted ZIP went straight past the `unreadable` branch of my Inference hooks rule. I thought encryption always produced that answer?**

It doesn't always. In Inference hooks file checks, a beta feature for Claude Enterprise organizations, `unreadable` means that a file can hold a Microsoft Purview label and Anthropic couldn't read one. An encrypted ZIP file normally gives `not_applicable` in `sensitivity_labels.type` instead, the answer for kinds of file that Anthropic doesn't read labels from. A PDF that opens with no password is another exception, and normally gives `found`.

Denying `unreadable` on your AI security server therefore blocks some encrypted files and misses others. For the ZIP, decide in your `not_applicable` branch, using the file frame's other fields and its content if you send it.